A construction firm's bid-review agent reads PDF specifications and project files. On its first run with version 1.x of the `anthropic` Python SDK it fails at import time on two names, one a type for PDF input and one a file-size constant from the agent toolset.

Both are pure renames. `anthropic.types.beta.BetaBase64PDFBlockParam` is now `anthropic.types.beta.BetaRequestDocumentBlockParam`, an identical type. In `anthropic.lib.tools.agent_toolset`, `READ_MAX_BYTES` is now `DEFAULT_MAX_FILE_BYTES`.

```python
# 0.x
from anthropic.types.beta import BetaBase64PDFBlockParam
from anthropic.lib.tools.agent_toolset import READ_MAX_BYTES

# 1.x
from anthropic.types.beta import BetaRequestDocumentBlockParam
from anthropic.lib.tools.agent_toolset import DEFAULT_MAX_FILE_BYTES
```

The old names are removed, so fixing the import lines isn't enough: every annotation and every use of the constant elsewhere in the code needs the new name as well. Running `pyright` or `mypy` with 1.x installed helps find the stragglers.